**Cheat sheet request: beta type names for an async tools loop, Python next to TypeScript?**

These apply when your Claude Messages API loop calls `client.beta.messages.create` because it also uses a beta feature such as server-side `fallbacks`. Async tools alone don't need them.

| Used for | Python | TypeScript |
| --- | --- | --- |
| Entries in `tools` | `BetaToolUnionParam` | `Anthropic.Beta.BetaToolUnion` |
| Messages | `BetaMessageParam` | `Anthropic.Beta.BetaMessageParam` |
| Tool results | `BetaToolResultBlockParam` | `Anthropic.Beta.BetaToolResultBlockParam` |
| Response content | `BetaContentBlock` | `Anthropic.Beta.BetaContentBlock` |

The Python names are imported from `anthropic.types.beta`:

```python
from anthropic.types.beta import BetaContentBlock, BetaMessageParam, BetaToolResultBlockParam, BetaToolUnionParam
```

Watch the first row: Python's tool union ends in `Param`, and TypeScript's doesn't. The beta types in both SDKs have `status` and the wait tool. Send the beta feature's header with the call.